**Q: I want to check how much each model call in my Claude Managed Agents session reads from cache. Is that exposed anywhere?**

A: Yes, on the `span.model_request_end` event. Its `model_usage` object is meant for cost tracking and efficiency analysis, and it holds `input_tokens`, `output_tokens`, `cache_creation_input_tokens` and `cache_read_input_tokens`:

```json
{
  "type": "span.model_request_end",
  "id": "sevt_456",
  "is_error": false,
  "model_request_start_id": "sevt_123",
  "model_usage": {
    "cache_creation_input_tokens": 0,
    "cache_read_input_tokens": 6656,
    "input_tokens": 3571,
    "output_tokens": 727
  },
  "processed_at": "2026-04-07T04:11:32.189Z"
}
```

Besides the token counts, the event carries `is_error` and `model_request_start_id`. If you convert cache reads into money, remember that the price of a cache read differs by model, so one fixed rate won't fit them all.